# Troubleshooting wakeup results in the Claude Agent SDK for TypeScript

A wakeup is the item that the `ScheduleWakeup` tool schedules for a later time after a requested delay. The entries below cover results from `ScheduleWakeup` and `CronDelete` that often surprise developers using the TypeScript Agent SDK.

**The delay differs from the one requested.** Check the boolean `wasClamped` in `ScheduleWakeupOutput`, which says whether the requested delay was clamped. The delay actually used is in `clampedDelaySeconds`, and `scheduledFor` holds the scheduled time as an epoch millisecond timestamp.

**A stop call reports `cancelledWakeups: 0`.** Calling `ScheduleWakeup` with `stop: true` cancels pending wakeups instead of scheduling a new one. A count of 0 means that nothing was pending. The count needs Claude Code v2.1.206 or later, and the companion flag `stopped`, which is true for such calls, needs v2.1.202 or later.

**A recurring `/loop` cron is still scheduled after the stop call.** This is expected, since `stop: true` does not cancel a recurring `/loop` cron.

**It is unclear whether a wakeup belonged to a loop.** From Claude Code v2.1.354, the output can include `outsideLoop`. A value of true means the call set or cancelled a wakeup that isn't part of a `/loop`. Earlier versions don't supply the field, so its absence there says nothing about the wakeup.

**A deleted job turned out to be a wakeup.** The `CronDelete` tool returns the deleted job's `id`. On Claude Code v2.1.321 or later, its output also carries `endedLoopWakeup: true` when the deleted job was a wakeup, for example one that `ScheduleWakeup` had set. The field's type is the literal `true`, so it is either present with that value or absent.